External Storage statuses in the Admin API each have a matching Claude Console label. An External Storage is Anthropic's record of a customer-owned bucket for Enterprise Frontier Safeguards (EFS, in beta), and its `status.type` maps to **Storage destinations** as follows:

- `pending_configuration`: Needs setup
- `available`: Ready
- `active`: Active
- `draining`: Draining

The first value describes a bucket that is registered and not yet activated. The second describes an activated bucket that no workspace uses.